**How does Claude actually hook into my other tools? Is there one method or several?**

There are two. The first goes through the web and uses a remote connector, which suits cloud services you sign into, such as Slack or Notion. The second goes through the Claude Desktop app and uses a desktop extension, which runs locally and suits things on your own computer, such as local files or a database on localhost. They differ in reach: a remote connector is available on web, mobile, Cowork, Claude Desktop and Claude Code, while a desktop extension is available only in Claude Desktop and Claude Code.